Less time on producing reports and more time on improving the data and context that employees query: that was the shift for the analytics team at Cyera after the company rolled out Claude. VP of AI Steve Klementowski described self-service analytics as something everyone in the company was now doing. Anthropic's Cyera case study identifies this change, which ran through Snowflake, as the broadest effect of the rollout.